The `cold-start-interview` skill, part of the product-legal plugin in Anthropic's claude-for-legal GitHub repository, is the setup interview that learns a company's risk calibration for product launches. It is split into parts, each with a time estimate. Part 2, on the review process, is allotted 3-4 minutes. Part 3, on marketing and claims, gets 1-2 minutes. Part 4, on seed documents (the user's past launch reviews), is allotted 3-4 minutes. The interview is run with this command:

```
/product-legal:cold-start-interview
```